Two engineers on a coding-bootcamp platform disagree. One wants Claude Fable 5.1 everywhere, and the other wants the smallest Claude model everywhere. The product has an agent that repairs broken exercises and a high-volume glossary lookup.

Anthropic's runs show limits at both ends. On a coding subset that Claude Fable 5.1 and the model one tier below it both largely saturate, the lower model at its default effort matched Claude Fable 5.1 for a fraction of the cost. The smallest model answered knowledge questions at a fraction of that second-tier model's cost per question, with markedly lower accuracy.

The smallest model therefore fits high-volume work with checkable outputs, such as the glossary if its answers can be verified, and not long agentic loops like the repair agent. For that agent, the team prices the second-tier model against Claude Fable 5.1 in cost per completed task on its own exercises.